**Q: I saw that Anthropic's pdf skill has an `extract_figures` function using pypdfium2. That's a finished figure detector I can drop into my pipeline, correct?**

No, it is only a sketch. REFERENCE.md of the pdf skill in anthropics/skills offers it as a second way to extract figures, using pypdfium2 (a Python binding for PDFium, Chromium's PDF library) plus image processing. It renders each page at `scale=3.0`, converts the bitmap to a PIL image and then a NumPy array, and builds a mask of non-white regions:

```python
import pypdfium2 as pdfium
import numpy as np

pdf = pdfium.PdfDocument(pdf_path)
for page_num, page in enumerate(pdf):
    bitmap = page.render(scale=3.0)
    img = bitmap.to_pil()
    img_array = np.array(img)
    mask = np.any(img_array != [255, 255, 255], axis=2)
```

The working code stops at the mask. Finding contours, extracting bounding boxes and saving the figures appear only as comments, and one of them says, "This is simplified - real implementation would need more sophisticated detection". Those steps are yours to write.